New objects under `slab/` are the failure signal to watch for a customer-owned bucket in Enterprise Frontier Safeguards (EFS, in beta). The folder receives Sealed Safety Data, so watching it for fresh arrivals is how you notice that the bucket has stopped working. Other signals are weaker. An email might not warn you, the bucket's status might not either, and `status.healthy` in the Admin API can remain `true` after the bucket breaks. Tell your Anthropic account team about a failure as soon as you can.